**`wait_for_message` in the Claude Cookbook latency multi-agent recipe**

`wait_for_message` is a client-side coordination tool with no parameters, defined in the Python Claude Cookbook recipe "Multi-agent teams under latency pressure and budgets". Its description tells the calling agent that it blocks until another agent sends a message or a helper finishes. It is not the only way to receive mail, since messages also arrive appended to the result of any other tool call. The empty dict and list passed to the recipe's `tool` helper mean no properties and nothing required:

```python
WAIT_FOR_MESSAGE = tool(
    "wait_for_message",
    "Block until another agent messages you or a helper finishes. Messages also arrive appended "
    "to the result of any other tool call.",
    {},
    [],
)
```